Usage data and feedback is the part of Claude Console's Data retention page (platform.claude.com/settings/privacy) that holds the feedback switch. That switch manages whether members of a Console organization are able to submit thumbs up / thumbs down feedback to Anthropic. An Admin of the Claude Console account goes to Usage data and feedback to toggle it on or off.